Writing Go tooling for a florist's ordering assistant, a developer files away a failed memory rebuild and expects three things: a new status, the leftover notes gone, and a way to restore the job later. None of them happens.

The job is a dream, a Claude Managed Agents feature in research preview on the Claude API that produces a reorganized memory store. Archiving a dream does one narrow thing. It sets `archived_at` (`ArchivedAt` in Go and C#, `archivedAt` in Java and PHP) on a dream that is `completed`, `failed` or `canceled`.

- `Status` stays the same, so this dream still reads `failed`. Check `ArchivedAt` to tell whether it is archived.
- The output memory store is not touched. Delete or archive it separately through the Memory Stores API.
- There is no unarchive, so the step is permanent.